Confusion is the cost that can come with offering Claude a very large number of tools in one Claude API request. Picture a support bot that began with order lookup and refunds, then collected dozens of unrelated functions as different teams added their own. Each addition is one more option for the model to weigh. The recommended remedy is to trim the list to what the task calls for, a practice summed up as limiting the tool count.